**Moving a Claude Code session to a gateway mid-way**

A Claude Code session that starts out sending plugin analytics and later moves to a third-party provider or a gateway stops sending them. This works because the conditions that disable analytics are consulted through `$.env` and `$.settings` ahead of each batch. A failure to read those conditions also results in no rows going out. The built-in plugin that performs this repeated check is the `telemetry` mod.